Interrupting the Jupyter kernel partway through a wiki build does not erase what the agents have already written. In Anthropic's knowledge-wiki quickstart, which builds a markdown wiki in a Claude Managed Agents memory store, the store retains its contents after an interruption. The run is also wound down: the agent is asked to stop, the notebook waits for the end of the run, and then the records are saved and the session is archived. This sequence is carried out by the `finally` block of the cell named "Run the build".